**ZDR status of Claude Managed Agents**

Zero data retention (ZDR) is not available for Claude Managed Agents, and that includes memory stores in self-hosted sandboxes, a beta feature. One exception exists: self-hosted Managed Agents under Legacy ZDR. Sessions in Managed Agents are stateful resources, and their transcripts persist until you delete them.
Outside the Legacy ZDR exception, the status is "Not eligible".